Two analysts share a desk. Rosa began using Claude Code in June 2026, and it has always filled her terminal with a flicker-free interface. Ben started in early 2026 and still sees the classic display. Neither recalls changing anything.

The date of first use explains it. For a Claude Code session that fetches feature flags from Anthropic, fullscreen rendering (a research preview) is the starting renderer if the person first used Claude Code on or after May 6, 2026. Otherwise the session starts in the classic renderer.

This default applies only when no earlier rule matches, such as an environment variable like `CLAUDE_CODE_NO_FLICKER`, a failed fullscreen start, iTerm2's `tmux -CC` mode, or a saved `tui` setting. Ben can run `/tui fullscreen` to match Rosa, and she can run `/tui default` to match him.